Every morning, a sales operations developer copies call notes into the company's customer database by hand. The database is already reachable through a remote MCP server, and she would like an agent to make those updates for her instead of merely drafting text that she pastes in.

The Claude Console agent builder for Claude Managed Agents, which is in beta, covers this in the MCP servers field of the agent definition. She adds the remote MCP server by entering its URL. In the same part of the builder, she authenticates the agent so that it can take action on her behalf. These are the two things her case calls for: the URL identifies the customer database's server, and the authentication lets the agent act for her. She can set up both visually, before writing any code.